**Q: Is pumping Windows messages just a best practice for the Zoom Windows SDK, something I could skip in a small tool?**

No. The key takeaway of the Zoom plugin's Windows message loop guide is that processing Windows messages while you wait for Zoom Windows SDK callbacks is not optional, and the SDK will not work without it. The SDK delivers callbacks through the Windows message pump, so unprocessed messages mean callbacks never fire. The guide also advises testing callbacks to confirm that your loop works, for instance by logging inside one:

```cpp
void onAuthenticationReturn(AuthResult ret) {
    std::cout << "CALLBACK FIRED!" << std::endl;  // Does this ever print?
}
```

If that line never prints, messages are not being processed.